**Q: A developer's nightly routine fired again after we signed him out by API. Would the Sign out everywhere button in claude.ai have stopped it?**

It wouldn't have. Neither the **Sign out everywhere** action on the Members page nor the beta Claude Enterprise Admin API request (`POST /v1/organizations/users/{user_id}/sign_out`) stops Claude Code routines. Routines that run on a schedule or on GitHub events keep starting new sessions.

Claude Code cloud sessions also keep running under both methods, whether they're on Anthropic's infrastructure or in one of your self-hosted environments. You may see some failures around the time of the sign-out, because work in progress when the request is sent, or work that starts soon after, can fail. The session itself continues.